For Claude Opus 4.5 (`claude-opus-4-5-20251101`) and Claude Haiku 4.5 (`claude-haiku-4-5-20251001`), the Messages API `thinking` field offers a single route to thinking: the type `"enabled"`. That is extended thinking, where Claude thinks against a token budget set in the required `budget_tokens` field. Without a `thinking` field, both models leave thinking off, and they also accept `"disabled"`. Adaptive thinking isn't available on them, so the type `"adaptive"` returns a 400 error.